**How long session transcripts are kept**

Transcripts of Claude Managed Agents (beta) sessions remain stored until you delete them, since a session is a stateful resource. This holds for sessions that mount GitHub repositories as well. In data handling terms, Managed Agents and its GitHub access are not eligible for zero data retention, abbreviated ZDR, apart from self-hosted Managed Agents under Legacy ZDR.